**After a 409 from the Claude Tag API, can I assume nothing was applied?**

Almost always. After a `409`, the Claude Tag API (a beta for Claude Enterprise organizations) has made none of the changes that you asked for, apart from two exceptions.

The first is a request that sets up a Slack channel. It might have set the channel up despite the conflict, and in that case it returns the error code `slack_channel_set_up_settings_conflict`.

The second involves a channel shared across workspaces of an Enterprise Grid. There, a change to the channel's reply mode might have taken effect even though you received a `409`. Read the channel to see whether it did.